**Should I always hold the wait call until my job finishes?**

*I've run async tools on the Claude Messages API for a while. My rule is simple: when Claude calls the wait tool, I leave it unanswered until a background job completes. Any exception?*

There is one involving server-side calls. Claude calls the wait tool when it has nothing to do or say until a result arrives, and your application normally does the waiting by holding that call. Before holding it, scan the response for a `server_tool_use` or `mcp_tool_use` block that has no result.

If you find one, don't hold the wait call. The API runs that server tool or MCP connector call only when your next request comes in, so a four-minute hold would postpone it by four minutes. Answer the response's `tool_use` blocks, including the wait call, in one `user` message.